File system access, local database connections and NPM-packaged servers are among the cases where a Claude Code plugin can run its Model Context Protocol (MCP) server on the local machine. In that arrangement the server is a child process, started and managed by Claude Code, which talks to it over stdin/stdout. It lasts only until Claude Code exits. The plugin-dev mcp-integration skill calls this server type stdio and considers it best for local tools and custom servers.